**All my async tool calls have finished, so `compaction` should be allowed again, right? I still get a 400.**

Finishing the calls doesn't lift the restriction. The `compaction` parameter, which belongs to compaction on demand, is rejected whenever `messages` contain a running result (`status: "running"`) or a late result (a later result for a call that already had one). What matters is that those blocks are still in the history, even if every call has ended. The Claude Messages API answers with this message:

```text
`compaction` cannot be used with a running or late `tool_result`
```

Leave the `compaction` parameter out of the request to clear the error.